**Disable methods that settings files can't override for Claude Code artifacts**

`CLAUDE_CODE_DISABLE_ARTIFACT` is one of three ways of turning off Claude Code artifacts that no settings file can reverse. Artifacts are the live pages Claude Code publishes from a session to claude.ai. The other two are turning artifacts off in a `--settings` file and an administrator turning them off in managed settings. Once any of these applies, no settings file turns artifacts back on.

```text
CLAUDE_CODE_DISABLE_ARTIFACT=1
```